The Swift LSP plugin, which gives Claude real-time Swift code intelligence, appears in the Claude marketplace under two categories, Engineering and Code. Its developer tier is Verified. The marketplace explains that label this way: "Verified plugins come from developers whose identity Anthropic has verified." The tier therefore describes a check on who the developer is.